A rate of 1,000 requests per minute can be within bounds or far over, depending on what those requests do. As retrieve, list or stream calls, they fit under 1,200 per minute. As calls that create agents, sessions or environments, they are more than three times the 300 per minute allowed. The fourfold gap separates the read-endpoint limit from the create-endpoint limit that Claude Managed Agents, a beta feature, sets for each organization. Spend limits and usage-tier rate limits still apply on top.